To try out an agent built for a custom use case in Anthropic's agent-sdk-workshop, a participant works from the repo root and calls the workshop's runner with the name of the blank-canvas exercise. That exercise is the Freeform breakout, and the runner takes `breakout` followed by `freeform` as its arguments. The full command to type in the shell is:

```bash
./workshop breakout freeform
```